**Is there a ready-made command in Anthropic's financial-services repo for filling in a three-statement model?**

Yes. Anthropic's `financial-services` repository on GitHub, titled Claude for Financial Services, bundles skills, slash commands and data connectors into vertical plugins. The financial-analysis vertical plugin defines such a command in `commands/3-statement-model.md`, with the description "Fill out a 3-statement financial model template". Its instruction is short: Claude loads the skill named `3-statement-model` and then populates a 3-statement financial model. The repository's README warns that nothing in it is investment, legal, tax or accounting advice, that outputs such as models are drafts for review by a qualified professional, and that you are responsible for verifying them.